After every move, a chess-coaching app on Claude Opus 5.6 adds a hint for that reply alone. The developer fears that the hint's disappearance will force the entire game to be processed again.

Send the hint as a turn-scoped system message in the Messages API (beta header `mid-conversation-system-clear-at-2026-08-21`), with the prompt cache breakpoint on the last block of the user turn just ahead of it:

```json
[
  {
    "role": "user",
    "content": [{ "type": "text", "text": "I played Nf3.", "cache_control": { "type": "ephemeral" } }]
  },
  {
    "role": "system",
    "clear_at": "next_user_message",
    "content": "Discuss pawn structure only."
  }
]
```

The player's next message clears the hint: it stays in the array but renders nothing. A breakpoint on the "Nf3" turn, or anywhere earlier, still matches on that request. With it on that very turn, the only content reprocessed is the one assistant turn between the cleared hint and the new user message.